Claude Models on Google Cloud (Anthropic managed) supports Enterprise Frontier Safeguards (EFS), the beta Zero Data Retention offering in which Sealed Safety Data (encrypted prompts, responses and model reasoning) goes to storage you own. On this platform, the bucket is in Google Cloud Storage. Customer-managed encryption keys (CMEK) are in Google Cloud KMS.